For a handover document, site reliability engineer Yusuf is drawing up a timeline of when each Anthropic tunnel was set up and when it was retired. His script has to parse the dates and tell live tunnels from retired ones.

Both dates come from the `anthropic_beta_tunnels` data source in the Anthropic Terraform provider (public beta). A tunnel's `created_at` and `archived_at` are RFC 3339 datetime strings for when it was created and when it was archived. `archived_at` is null if the tunnel is not archived, so a null check separates the two groups. Archived tunnels appear only when `include_archived` is true.

```hcl
data "anthropic_beta_tunnels" "timeline" {
  include_archived = true
}

output "archived" {
  value = [for t in data.anthropic_beta_tunnels.timeline.items :
    t.id if t.archived_at != null]
}
```